A stitched talking-avatar video can end up sounding like 2-3 different people, because Seedance 2.0 R2V (reference-to-video) chooses a different voice per call when it has no audio reference. To prevent this, the QuickDesign skill's UGC video pipeline says the reference-audio step is not optional on any video with more than one segment. Each segment after the first carries this line in its generate command:

```bash
--reference-audio <seg1-audio.mp3>        # MANDATORY — voice continuity anchor
```